Having approved a printing partner's organization, the developer of a wedding-invitation service crosses every partner-related call off the cleanup list, including one that fires the partner's Claude Code routine when a proof is ready.

That call has to go back on the list. In Claude Managed Agents (beta), adding a trusted organization lets its API keys and access tokens work in your sandboxes, with two exceptions. Calls that fail with a key from any organization must still move out of the `limited` cloud sandbox. So must calls that trigger a Claude Code routine in another organization, whether or not it is trusted. The developer can trigger the routine from the service's own servers or CI, or from a narrow custom tool that the application runs and whose input it checks if the agent needs the result during the session.